`thinking.display` controls the contents of every `thinking` content block in a Claude Messages API response. It can be set alongside `type: "adaptive"` (adaptive thinking) or `type: "enabled"` (legacy manual extended thinking). With `"summarized"`, the block's `thinking` field holds a summary of the thinking. With `"omitted"`, that field is empty. An empty field does not make the block disposable: it still has to be passed back to the API.

```json
{"type": "adaptive", "display": "omitted"}
```